While writing his thesis, a graduate student in philosophy wants to see everything he marked in one long paper, mark another sentence and attach his own comment to it. The paper is a Reader document. The Readwise plugin for Claude works with highlights in Reader documents through three tools:

```
reader_get_document_highlights
reader_create_highlight
reader_set_highlight_notes
```

reader_get_document_highlights retrieves the highlights belonging to a document. reader_create_highlight makes a new highlight, which covers the extra sentence he wants marked. reader_set_highlight_notes sets the notes on a highlight, which is where his comment goes. All three carry the reader_ prefix, which in the Readwise plugin marks tools for Reader, as distinct from the readwise_ tools such as readwise_create_highlights.